**I'm new to monday and keep seeing the name Sidekick. What is it supposed to do for me?**

Sidekick is monday's personal assistant. monday's Claude Marketplace listing introduces it with the line "Get a personal assistant for every task" and makes two claims about it: Sidekick knows what you're working on, and it helps you get that work done. The listing presents Sidekick as its own capability, separate from the ready-made or custom agents that join a team and are assigned and reviewed like teammates. monday itself is an AI workspace, labeled "Powered by Claude" in the marketplace, that runs on a customer's own docs, boards, meetings and data.